Tomás is a freelance analyst whose client, an online bookshop, saw visits jump on a single weekend. The client asks whether the jump came from real readers, automated traffic, a newsletter campaign or links from AI tools. Tomás wonders whether one plugin could equip his AI agent for all of those questions.

The GA4 Skills plugin, made by Surendran B and listed in the Claude marketplace, names each of them. According to its listing, its 11 Google Analytics 4 skills cover accurate anomaly triage, matched period comparisons, UTM attribution, AI referrals, bot filtering, ecommerce, and experiment impact. For Tomás, anomaly triage concerns the jump itself and bot filtering concerns automated visits. UTM attribution, which credits visits to tagged campaign links, concerns the newsletter, while AI referrals concerns traffic from AI tools. The listing is at https://claude.com/marketplace/plugins/ga4-skills.